Brendan MacLean, principal developer of the Skyline protein analysis software, advises developers on legacy codebases that the to-do lists and plans Claude generates don't persist across sessions. What persists is recorded context, which has to be maintained deliberately. Most developers skip this part, and that is why their success plateaus. His instruction is: "Invest in building and maintaining your context layer. And treat it like any other project artifact: version it, grow it, maintain it."